**Fields of a `memory_store` resource entry**

`"type": "memory_store"` marks an entry in a Claude Managed Agents session's `resources` array as a memory store, a beta collection of text documents that persists across sessions. The entry also carries `memory_store_id`, the store's ID in the form `memstore_...`. Two further fields are optional: `access`, which is `read_write` or `read_only`, and `instructions`, which gives the agent guidance for this session. The Python SDK takes the array as an argument when creating the session:

```python
session = client.beta.sessions.create(
    agent=agent.id,
    environment_id=environment.id,
    resources=[
        {
            "type": "memory_store",
            "memory_store_id": store.id,
            "access": "read_only",
        }
    ],
)
```